Raw scores that top out at 100, or at 5, match none of the defaults in the hillclimb/v2 schema. For a float or judge metric the assumed maximum is 10, and for a binary metric it is 1. A hillclimb eval whose grader works on a different range should therefore write the real upper bound into `state.json`. The place for it is the optional `scale` number on the `Metric` object that defines the criterion:

```json
{ "id": "helpfulness", "kind": "judge", "scale": 5 }
```